An engineering manager, Dmitri, sees a teammate's user ID on a flagged Claude message and is about to ask why she typed it. On another item, the email is blank, and he suspects a bug.

Both observations have explanations in how Get Review Item (`GET /v1/compliance/review/items/{item_id}`, a beta Compliance API endpoint) attributes messages. An `actor` of type `user_actor` can be any of three people: the signed-in user who sent the message, the user that the sending API key is linked to, or the creator of a key in a Claude Code Workspace. His teammate may be named through a key, so the attribution alone doesn't show that she wrote the text.

The blank email is expected too. `email_address` is set only for a current member of an organization that the API key can read, and is otherwise null. The `user_id` (`user_...`) identifies the user in either case.